**Configuring the Salesforce MCP server through MDM or a bootstrap server**

Admins who manage Claude Desktop through MDM or a bootstrap server describe Salesforce's hosted MCP server in JSON. The transport is `http`, and the `oauth` object carries the registered Salesforce agent's Consumer Key as `clientId`, one authorization server URL and the callback host:

```json
{
  "name": "salesforce",
  "transport": "http",
  "url": "https://api.salesforce.com/platform/mcp/v1/platform/headless",
  "oauth": {
    "clientId": "YOUR_CONSUMER_KEY",
    "authorizationServer": ["https://login.salesforce.com"],
    "callbackHost": "localhost"
  }
}
```

This object goes into the `managedMcpServers` key.